A night-shift nurse named Priya is also finishing a degree. She has a stack of long readings, a statistics topic she doesn't follow, and an awkward conversation coming up with her supervisor about hours. She wonders whether one AI assistant could help with such different things.

Anthropic's claude.com homepage lists what Claude, its AI assistant, can do. According to Anthropic, Claude can process large amounts of information, brainstorm ideas, generate text and code, help users understand subjects, coach them through difficult situations, and simplify busywork so they can focus on what matters most.

Priya's needs match three items on that list. The readings are a large amount of information to process, the statistics topic is a subject to understand, and the talk with her supervisor is a difficult situation to be coached through.